**Q: I'm sketching the setup for background tool calls with a Claude agent and keep losing track of what gets created when. What's the sequence?**

Setting up an async-tools client in Claude Managed Agents (beta, header `managed-agents-2026-04-01`) takes three steps.

1. Create an agent that has your custom tool. In Python, call `client.beta.agents.create` with a `name`, a `model` such as `claude-opus-5-6`, and a `tools` list. Keep the returned `agent.id`, which starts with `agent_`.
2. Create a session for that agent with async tools turned on. Keep the session's ID, which starts with `sesn_`.
3. Use the session ID for all event traffic: `client.beta.sessions.events.send` to send events and `client.beta.sessions.events.stream` to read them.

The prefixes tell you which ID you're holding. The send and stream calls take the `sesn_` one.